An enterprise architect reviewing a modernization plan has two questions before anything else: why is this happening, and where does each old piece end up? The Modernization Brief written by the code-modernization plugin's modernize-brief command answers both at the top of `MODERNIZATION_BRIEF.md`.

Part 1, Objective, is one paragraph that says from what, to what, and why now.

Part 2, Target Architecture, describes the end state. It contains a Mermaid C4 Container diagram that names every service, data store and integration. After the diagram comes a table mapping each legacy component to its target component or components. The architect can look up any piece of the old system in that table and see what takes its place in the new one.